**The `hosts` relevance signal**

`hosts` is a field of `relevance.signals` in a Claude Code plugin's `marketplace.json` entry. It lets Claude Code suggest the plugin when a listed hostname is seen in an `http://` or `https://` URL in a Bash command during the session. Matching is exact and case-insensitive. Write each entry as a bare lowercase hostname with no scheme, port or path. The limit is 20 entries of 128 characters each.

```json
"relevance": { "signals": { "hosts": ["registry.terraform.io"] } }
```